**Q: Our organization-wide external sharing setting is off, so I figured no Claude artifact could be allowed out by link. Can an admin make an exception, and would I see it?**

An organization admin can allow one artifact to be shared outside the organization by link while the organization-wide external sharing setting is off. The Compliance API records this as a `claude_artifact_external_sharing_permission_updated` activity, and the same activity type is recorded when that permission is revoked.

Each record carries `claude_artifact_id`, the tagged ID of the artifact, and an `action` that tells you which way the change went: `allowed` or `revoked`, with `unspecified` as a third listed value. To list only these events, filter by type:

```
GET /v1/compliance/activities?activity_types[]=claude_artifact_external_sharing_permission_updated
```